**`disableEssentialTelemetry`, `disableNonessentialTelemetry`, `disableNonessentialServices` and `deploymentOrganizationUuid`**

These managed-configuration keys are part of the Telemetry & updates category in Claude Desktop on 3P, the third-party deployment of the desktop app. `disableEssentialTelemetry` is displayed as "Block essential telemetry" and `disableNonessentialTelemetry` as "Block nonessential telemetry". `disableNonessentialServices` is displayed as "Block nonessential services", and `deploymentOrganizationUuid` as "Organization UUID". Each of the four carries the Admin Console badge, so it also works with that kind of deployment.